**Speed-to-lead and the generic acknowledgement**

The speed-to-lead skill in Anthropic's Small Business plugin has a gotchas file that tells Claude to answer the question a prospect actually asked. It warns against a generic acknowledgement such as "Thanks for reaching out, we'll be in touch shortly." According to the file, the prospect already assumed that would happen, so the line buys nothing and burns the one moment when a real answer would have won the job. The file sums up the rule as "Answer the question they asked. That is the whole difference."